An engineering manager has finished a trial in which one team was given its own arrangement for a Plugin that the company owns. He doesn't want to edit that arrangement. He wants it gone, and he asks which request takes it away.

The answer in the Claude API is the beta endpoint Remove Plugin Installation Setting:

```
DELETE /v1/organizations/plugins/{plugin_id}/installation_settings/{target}
```

Installation settings say which members a Plugin is for. This request removes an organization-owned Plugin's own installation setting, either the one for the whole organization or the one for a single RBAC Group. In the manager's case, the setting to remove is the one for the trial team's RBAC Group. He fills in `{plugin_id}` and `{target}` and uses `DELETE`, since a `POST` to the same path sets or changes a setting instead.